**Error codes of `advisor_tool_result_error`**

`advisor_tool_result_error` is the error form of the `content` in an `advisor_tool_result` block of the Claude API's beta Messages API. Its `error_code` field takes one of seven strings: `max_uses_exceeded`, `prompt_too_long`, `too_many_requests`, `overloaded`, `unavailable`, `execution_time_exceeded` or `model_not_found`. The object's schema name is `BetaAdvisorToolResultErrorParam`, and it consists of `type` and `error_code` only.

```json
{"type": "advisor_tool_result_error", "error_code": "prompt_too_long"}
```